Several background workers in a warehouse inventory dashboard each renew a user's login whenever they notice it looks stale. Two sometimes fire close together with the same stored credential, and users end up logged out.

The dashboard uses signing in with Claude, a Beta Service, where a refresh token works until a refresh replaces it. Every refresh response contains a new `refresh_token`, and the previous one stops working with no grace period. Sending an old token after a response has replaced it is worse than a wasted call, because it might also end the app's newest tokens.

The developer should let only one refresh run at a time for each person's token, for example behind a lock, and save the new `refresh_token` as soon as the response arrives. Waiting workers then read the saved value and never resend the replaced one.